Setting up a fresh laptop, a new hire at a concert-ticketing company wants to run the team's Terraform project for Claude's Slack settings and can't see where credentials belong.

For Claude Tag, Anthropic's Terraform provider needs two pieces of information in two places. The first is an Enterprise Admin API key, which the provider reads from an environment variable:

```bash
export ANTHROPIC_API_KEY="your-enterprise-admin-api-key"
```

That key needs the `read:claude_tag` scope, plus `write:claude_tag` to apply changes. The second is `organization_id` in the provider block, set to the ID of the company's Claude Enterprise organization.

The provider must also be installed, and the Claude Tag API prerequisites must be met, since the provider's `anthropic_beta_claude_tag_*` resources call that API. The Claude Tag API is in beta and limited to Claude Enterprise organizations.